**No cache writes, or sudden misses, on a live commerce agent**

When nothing is written to cache at all, the request prefix may be under the model's minimum cacheable length. When hits stop on a running deployment, someone may have toggled a skill, an extension or a `(prompt)` config field, each of which should be shipped as a redeploy. Misses also follow from picking a prompt variant request by request, where the choice should be fixed for the whole deployment. Anthropic's commerce-prompt-caching skill, for the commerce-agents reference agents, lists all of these among the things that break a hit.